**Q: I pressed Ctrl+X on a row in agent view expecting it to disappear, and it's still listed. Also, how do I tidy this list in general?**

One `Ctrl+X` only stops the session. In Claude Code's agent view, deleting takes a second `Ctrl+X` within two seconds of the first.

These keys handle the rest of the organizing:

- `Ctrl+S` switches grouping between state and directory
- `Ctrl+T` pins or unpins the selected session
- `Ctrl+R` renames it
- `Shift+↑` and `Shift+↓` move it up or down in the order

Agent view is the `claude agents` screen that lists your background sessions. It is in research preview, so the shortcuts may change; pressing `?` shows the current ones in context.